**Q: Apart from tool usage, what else does the executor in skill-creator log about a run? I want output size and error counts.**

Both are in `metrics.json`, which the executor agent of Anthropic's skill-creator plugin (`anthropics/claude-plugins-official`) produces at `<run-dir>/outputs/metrics.json`. Besides the tool call counts, it records five fields:

- `total_steps`: the number of major execution steps.
- `files_created`: the list of output files created.
- `errors_encountered`: the number of errors during execution.
- `output_chars`: the total character count of output files.
- `transcript_chars`: the character count of the transcript.

```json
"total_steps": 6,
"files_created": ["filled_form.pdf", "field_values.json"],
"errors_encountered": 0,
"output_chars": 12450,
"transcript_chars": 3200
```

Both size fields are measured in characters, one for the output files and one for the transcript.